The Google Drive connector links Claude on Claude.ai to files stored in a user's Google Drive. In the content-repurposing workflow, connecting it is the required context step, because it lets Claude reach both the content to be adapted and earlier work. Typical files are the original document and a communication style guide. Claude can study these references so that the new copy matches the user's writing style. Connectors in general give Claude access to the tools where work is stored.